**`filter[]` on Get Plugin Usage**

`filter[]` scopes the results of `GET /v1/organizations/analytics/plugins` in the Claude API's beta organization analytics. Each entry is a `dimension:value` string:

```
filter[]=rbac_group_id:{id}
```

Four dimensions are supported: `plugin_name`, `product`, `rbac_group_id` and `user_id`. Repeated entries for the same dimension are combined with OR, while entries for different dimensions are combined with AND. A request can hold at most 100 entries, and naming an unsupported dimension returns a 400 error.